**Where a Beta MCP extension is going next**

A Model Context Protocol (MCP) extension leaves the Beta stage either by becoming a Stable extension or by being promoted into the core specification. Each extension in Beta declares which of the two it is aiming for, Stable or Core. That declaration can be revised for as long as the extension stays in Beta. In the MCP extension lifecycle, the declared target is known as the extension's intended destination.